A genealogy service lets customers build a family tree with an agent over many weeks. One customer returns after six weeks and asks for the chart file that the agent made earlier. The conversation is intact, but the file is gone.

This is how Claude Managed Agents (beta) treats sandboxes. Thirty days after a sandbox is created, its state (files, installed tools, and so on) is unrecoverable, and a resumed session starts from a fresh sandbox. Using the session in the meantime doesn't postpone the date. Conversation history is separate and lasts until you delete the session, which explains why the chat survived.

The lost chart can't be restored from the old sandbox. For future customers, have the agent write important artifacts, such as charts and source lists, to outputs before the 30-day window ends. Any workflow that depends on sandbox contents needs this step.